An entry yielded by `$client->messages->batches->resultsStream($batch->id)` in the Claude PHP SDK represents one request from a message batch. Its `customID` property identifies the request. Its `result` property holds the outcome: `result->type` gives the status string, and when that string is `'succeeded'`, `result->message` contains the response from the Claude API.

```php
foreach ($client->messages->batches->resultsStream($batch->id) as $entry) {
    $id = $entry->customID;
    $type = $entry->result->type;
    if ($type === 'succeeded') {
        $message = $entry->result->message;
    }
}
```